So that sessions could upload build artifacts, a cloud engineer attached a generous instance profile to the virtual machine hosting her runner and let sessions borrow it. The machine serves Claude Code self-hosted environments, available in public beta on Team and Enterprise plans, where runners execute model-directed code for everyone who can dispatch a session.

Least-privilege host IAM is the right setup for production. The compute identity attached to the runner host, such as an instance profile or a node service account, should grant only what the runner itself needs. She should strip the upload permissions from the instance profile. Sessions should obtain their own credentials through the operator's wrapper script rather than inheriting the host's, so the upload token is minted per session there.